Owen contributes to an open-source library. He wants a different `BASH_DEFAULT_TIMEOUT_MS` for Claude Code in this repository alone, without pushing it on other contributors or changing his other projects.

The file for that is `.claude/settings.local.json`. Environment variables under its `env` key affect only him and only this project:

```json
{
  "env": {
    "BASH_DEFAULT_TIMEOUT_MS": "300000"
  }
}
```

There is one thing to check before his next commit. The file gets gitignored when Claude Code itself saves a setting to it. Owen created his copy by hand in an editor, so that step is his responsibility. He adds this line to his gitignore so the file stays out of the repository:

```text
.claude/settings.local.json
```